**What a developer has to control for connector sign-up**

Three things must be in the developer's hands before new users can sign up with Claude from a connector, a beta feature. One is the domain of the homepage, where control has to be provable. The other two remain the developer's responsibility to control even when an outside vendor does the hosting: the login page and the authorization endpoint.